The `k12-lesson-differentiation` skill from Anthropic applies several defaults silently to a social studies lesson when the teacher has not specified otherwise. There are 3 levels, named below, at and above. Scope is the full lesson, meaning all phases plus the exit ticket. The UDL features, which are sentence stems and a vocabulary glossary, go in all three student worksheets and are not limited to the Below tier. Rule R8 of the skill's social studies reference lists these defaults.